**We're porting our own browser automation to Claude. On success I send back the tab list in a state block. Does a failed action need one too, so Claude knows where things stand?**

No, leave it out. With the browser use tool (`browser_toolset_20260801` on the Claude Messages API), your application runs each member call, such as `navigate`, and reports a failure as an ordinary error `tool_result`. It sets `is_error: true`, explains the problem in text content, echoes `"toolset_name": "browser"`, and carries no `browser_state` block, which is the tab inventory you described. A tab that opened during the failed call shows up in the `tabs` list of the next successful result.

```json
{
  "type": "tool_result",
  "tool_use_id": "toolu_01LeUTyqkhRxBFq1QTG3pkwN",
  "toolset_name": "browser",
  "is_error": true,
  "content": "Error: Navigation to https://example.com/status timed out after 30 seconds. The page may be unavailable."
}
```